A solo developer won cloud credits at a hackathon for her bird-identification journal, and she can claim them from only one provider. Before choosing, she wants to confirm that the choice won't leave her on a preview version of the interface for sending prompts to Claude.

That interface is the Messages API, which gives direct model prompting access, and it is stable on seven platforms:

- Claude API
- Claude Platform on AWS
- Amazon Bedrock
- Amazon Bedrock (bedrock-runtime)
- Claude Models on Google Cloud (Anthropic managed)
- Claude Models on Google Cloud (Google managed)
- Microsoft Foundry

Three entries carry the Amazon or AWS name, two are on Google Cloud, one is Microsoft's, and one is the Claude API itself. Whichever of these providers she picks, the Messages API has stable status there. One difference to track is model lifetime, because partner-operated platforms set their own retirement schedules.